# FAQ: guest passes, stickers and terms in Claude's Holiday 2026 offers

**How many extra guest passes are there?**
In the Holiday 2026 promotion, a Claude Max subscriber receives 1 and an Ultra subscriber receives 2, delivered over the first few days. Someone who moves from Pro to Max or Ultra during the offer gets that plan's extras too.

**What are the conditions?**
You must pay on the web and have subscribed for 31 days or more, a count that restarts if you cancel and buy again. Subscribers billed in the EU, UK, Switzerland, Norway, Iceland, Liechtenstein, South Korea, Brazil, Israel, India or Indonesia are excluded.

**What does a pass do?**
It gives 7 days of Pro to a friend who is new to paid Claude. Unless the friend cancels, it then renews at Pro's regular price where they live. If they go on to pay for a plan, you get $10 in usage credits, expiring one year after you receive them. The Guest Pass Terms apply.

**Who can order the stickers?**
Claude Code's holiday letter offers a free pack with Pro, Max, Ultra or Team, trials and new subscribers included. Order by January 3, 2027 from Brilliant, a separate company that ships them and collects your address on its site under its terms. The limit is one per person, 18+, while supplies last and only where Brilliant ships. The offer is void where prohibited, has no cash value and can end at any time. Recipients follow their employer's gift rules.

**Can the usage promotion be transferred or withdrawn?**
Neither it nor its limit reset is transferable or has cash value. Fraud, abuse or terms violations can lead to removal. Anthropic will announce any early end or change in the app.